For a quarterly review, Mei, head of workplace technology at a publisher, wants figures on messaging, user sentiment, app versions and call quality in Zoom, beyond per-meeting records.

The Dashboards tag of the Zoom Accounts API has endpoints for each, according to the Accounts reference in the Zoom plugin, a partner-built Claude plugin in anthropics/knowledge-work-plugins:

```
GET /metrics/chat                           chat metrics
GET /metrics/client/feedback                list Zoom meetings client feedback
GET /metrics/client/feedback/{feedbackId}   get Zoom meetings client feedback
GET /metrics/client/satisfaction            client meeting satisfaction
GET /metrics/client_versions                client versions
GET /metrics/crc                            CRC port usage
GET /metrics/quality                        meeting quality scores
```

One spelling detail matters to Mei's developer: feedback and satisfaction sit under `client/` with a slash, while versions use `client_versions` with an underscore. Every call is a `GET` under the base URL `https://api.zoom.us/v2`.